Users of ConEmu, Ghostty 1.2.0 or later, or iTerm2 3.6.6 or later can check whether a Claude Code session is still busy without switching to it. In those terminals, and only those, Claude Code reports an in-progress state that shows up as an indicator on the tab or taskbar. The behavior is on by default. It is governed by the Boolean `terminalProgressBarEnabled`, listed as **Terminal progress bar** in `/config`. To turn the indicator off, add this to a user, project, local, or managed settings file:

```json
{"terminalProgressBarEnabled": false}
```